A publisher of travel guides runs two Rust jobs: one asks Claude for single captions, and the other submits whole chapters as a batch. The developer worries that resending after a hiccup could submit the same chapters twice, and plans to write resend logic by hand.

The Anthropic Rust SDK (beta) already retries, and it accounts for that risk. By default it retries up to two times, making three attempts in all, for these failures:

- connection errors and timeouts
- 408 Request Timeout
- 409 Conflict
- 429 Too Many Requests
- 5xx server errors

Some create methods follow a narrower rule in order to avoid duplicate resources. `client.messages().batches().create()` is one of them: the SDK retries it only after a 429 or when it can't connect. The chapter job's batch submission therefore isn't resent after a timeout or a 5xx status.